**Ready-made HR skills in Claude Cowork**

HR work in Claude Cowork can begin from prebuilt skills instead of a blank prompt. Recruiting, onboarding, performance reviews, comp analysis, and org health reporting are all covered by a single package of 9 skills, one of which is `/recruiting-pipeline`. That package is the Human Resources plugin, and where an admin manages plugins it may not be available yet.